**Q: If I share my Claude skill with a colleague, can they change it? And do I have to re-share every time I fix something?**

No on both counts. A skill shared on a Claude Team or Enterprise plan is view-only: the recipient can enable it and use it but can't edit its contents. When you update the skill later, recipients automatically get the new version the next time they use it, so there is nothing to resend.

Access stays in your hands as the owner. You can remove someone's access at any time, and if a recipient leaves the organization, their access is removed automatically.